**I just added `billing_policy` to a Claude API request. Anything else to turn on?**

Add the beta header value `user-profiles-billing-2026-10-01` to that request. `billing_policy` belongs to Linked billing, the beta feature through which a customer's Claude organization pays for requests that your back end sends, and any request that sends `billing_policy` needs this header.

The rule follows the parameter. A request with `billing_policy` must carry `user-profiles-billing-2026-10-01`, while a request without `billing_policy` has no need for it. Copy the value exactly, including the date at the end. Since Linked billing is part of Claude Platform OAuth, a prerelease Beta Service, expect that parameters and behavior can change before the beta ends.